Input to Claude Opus 5 can be text and images, and what the model returns is text. Two token limits apply to this legacy model (`claude-opus-5` on the Claude API). Its context window holds 1M tokens, and its maximum output is 128K tokens. The 128K figure is the limit for the synchronous Messages API; the Message Batches API has a separate, higher limit in beta.